The `anthropic_beta_tunnel` resource in the Anthropic Terraform provider manages an MCP tunnel, which lets Anthropic reach MCP servers inside a private network. Each tunnel has a token, but that token is not among the resource's attributes. As a result, Terraform does not store it. Anyone who needs the tunnel's token has to get it from the Console or from the API.